# Decision guide: workflows, subagents or an advisor

An agent in Claude Managed Agents (beta) with `multiagent.type` set to `"multiagent_20261001"` has three settings, and each is switched independently. On Amazon Bedrock only the `coordinator` type is accepted, so this guide doesn't apply there.

| Need | Setting | Default | Configuration |
| --- | --- | --- | --- |
| Run many agents from a program | `workflows` | Enabled | `workflows.predefined_agents`, up to 20 |
| Delegate to listed agents, or agents the agent defines itself | `subagents` | Enabled | `subagents.predefined_agents`, up to 20 |
| Consult an advisor model | `advisor` | Disabled | A `model`, with no agent list |

**Does the job have many pieces?** Reviewing hundreds of documents or cross-checking many sources suits `workflows`. The agent writes a phased program that combines the agents' results, and the server executes it in the background as a workflow run. The agent may keep working or end its turn, and parallel agents can shorten a long task.

**Must some run agents use a different model?** Inline agents, the ones a workflow defines for itself, take the model of the agent that the session runs. For another model, create those agents first and list them in `workflows.predefined_agents`. A run can draw on inline agents, listed agents, or both, and with nothing listed the workflow defines every agent.

**Is the agent you want to list eligible?** Not if it has `multiagent` set: such an agent can't appear in another agent's subagent list or workflow list. Self-reference is allowed in either list through `{"type": "self"}`, which reads back as the agent's own `id` and `version`.

**How will you supervise the agents?** Each one has a session thread with a separate event stream. You can list, interrupt or archive threads, read their events, and handle tool permissions across them.